**A 400 on a tool answer should not end the loop**

The server can reject a custom tool answer that arrives after it has archived the thread that made the call. For a Claude Managed Agents (beta) client following dynamic workflow runs, the right reaction to that 400 is to write a log line and move to the next event. The answer in question is the one sent on arrival for each `agent.custom_tool_use` whose `evaluated_permission` is `allow`. Python SDK code catches the refusal around its `client.beta.sessions.events.send` call with this handler:

```python
except anthropic.BadRequestError as error:
    print(f"Answer to {event.name} refused: {error.message}")
```